Skill bundling, in Agent Skills on Claude Platform, means storing extra files in the same directory as a Skill's `SKILL.md` instructions. An Agent Skill is a directory of instructions, code and reference material that Claude draws on when a request calls for it. A bundled file uses no tokens until Claude accesses it, so leaving it unread has no context penalty. Because of that, the amount a Skill can bundle has no practical limit. Comprehensive API documentation, large datasets and extensive examples all fit.